**Decision guide: a funding query came back empty**

The funding-digest skill in the S&P Global plugin pulls rounds with `get_rounds_of_funding_from_identifiers`. When a company that should have activity returns nothing, these checks apply.

**Was the role right?** `company_raising_funds` asks what rounds a company raised, and `company_investing_in_round_of_funding` asks what an investor invested in. Choosing the wrong one returns empty results silently.

**Is the name spelled exactly?** According to the skill, S&P Global ignores case, so "openai" and "OpenAI" resolve alike, but it is strict about spelling and punctuation. "Character AI" may fail where "Character.ai" succeeds.

**Is this a known mismatch?** The file `references/sector-seeds.md` holds warnings and alias notes on well-known companies that are subsidiaries, have been acquired, or need a specific legal name. It also gives `company_id` values for known alias mismatches, meant for direct use when the brand name fails.

**Still in doubt about the identifier?** Use the `company_id`, which has a form like `C_1829047235`. The skill describes it as guaranteed to resolve.

**Have all fallbacks failed?** Only after retries with the legal entity name or an alternate identifier are exhausted is the company logged as "no data".

Timing matters as well. With a large universe of 50+ companies, queries run in batches of 15–20, and the empty results of each batch go through the fallback steps before the next batch begins.